A screenwriting assistant built on `claude-opus-5-6` crashes before it ever asks Claude for a new scene. The failing step is the small preflight call that sizes up the draft conversation, and it started after the app began swapping in a different set of tools mid-session. The developer had assumed a call that only counts couldn't reject anything about past reasoning.

On the Claude API, token counting can return the same 400 error as a Messages request when a thinking block fails the prefix check, meaning something before the block changed after Claude produced it:

```text
messages.1.content.0: Invalid `signature` in `thinking` block. The block is bound to a different conversation. Remove the block, or set `thinking.block_binding.prefix_mismatch_behavior` to "drop_block".
```

Retrying the identical call can't succeed, since the history still holds the change, and removing only that one block isn't enough. Token counting accepts `prefix_mismatch_behavior` under `anthropic-beta: thinking-binding-controls-2026-08-01`, and append-only code is the long-term fix.